Consider a Java service that calls Claude through a provider with no server-side support for refusal fallbacks. The beta `fallbacks` request parameter depends on that support, and a refused request that has no fallback simply stops. For this situation the fallback logic can run on the client side, within the application. The Claude Java SDK class that supplies it is `BetaRefusalFallbackInterceptor`.